A data engineer watches an agent's filings script fail because a method it expected no longer exists on an object. She wants the agent to recover sensibly without hammering the government server with retries.

The `edgartools-sec-data` skill in anthropics/cwc-workshops anticipates this, because the API surface of the `edgartools` Python package evolves. When an attribute or method is missing, the skill tells the agent to inspect the object with `dir(obj)` or `help(obj)`, or to fall back to `filing.text()`, the plain text of the whole filing, with targeted searching. If it falls back, it notes that in its output.

On load, the skill says to be polite to EDGAR, the SEC's filing system, by keeping requests to what is needed. It points out that the library caches everything within the session.